Fxmacrodata is the connector included in the FXMacroData plugin for Claude, a marketplace plugin for economic and foreign exchange data. Its job is to connect to the address mcp.fxmacrodata.com. In the plugin's list of what is included, this connector appears alongside three skills and six slash commands, and it is the only entry that names a host.